**Faster uploads without mangled receipts**

Tomasz maintains an expense-reporting app that sends receipt photos to the Claude API. To speed things up, the phone saves each photo as a JPEG, and the server compresses it again. Responses now arrive sooner, yet totals are sometimes wrong.

Lossy compression is a legitimate way to cut latency: JPEG, or WebP in lossy mode, makes requests smaller. The price is compression artifacts, which can degrade how well Claude performs on the image. Repeated passes are especially harmful, and aggressive JPEG settings can leave text hard to make out.

Tomasz drops the second compression step and eases the quality setting on the first. To confirm the settings suit receipt reading, he opens the exact files that go into his API requests and checks the print by eye, since the originals on the phone would not show the damage.